One job that structured outputs handle on Claude Platform is formatting an answer as an API response. The feature makes Claude follow a JSON schema supplied with the request, so a schema describing a response body yields API-ready JSON that matches it. A typical body has `status`, `data`, `errors` and `metadata` fields. Whenever Claude's answer needs the format of an API response, this is the feature to pick.